Claude's Enterprise Frontier Safeguards had Salesforce among its private beta participants, according to Meir Amiel, Salesforce's President and Chief Trust and Infrastructure Officer. In an interview published December 18, 2026, Amiel said he found it encouraging that Salesforce and Anthropic had been able to work together on security and privacy capabilities "at the architecture level, not just the policy level." Anthropic's closing note on the same article described Enterprise Frontier Safeguards as "now in public beta."